A solo consultant can explain in two sentences the weekly task that he wants automated, but he has no idea how to write it as a program or get it running anywhere. He wonders which of those steps would still fall to him. On CodeWords, Agemo's workflow automation platform, he would describe the automation in plain language. CodeWords then interprets the request, generates the necessary code and deploys it, and all three steps happen through conversation. To understand what a user wants to build, the platform combines Claude's code generation with what Anthropic's case study calls surrounding context intelligence. The consultant supplies the description, while CodeWords handles both the coding and the deployment.